**Is there a conversion table from thinking budgets to effort? We used 10000 tokens on Claude Sonnet 4.6 and I want the matching level.**

Don't pick the level by converting the budget. When you move from extended thinking, where `budget_tokens` sets the depth, to adaptive thinking, where `output_config.effort` does, the old number shouldn't be mapped to a level.

Begin with the effort level that Anthropic recommends for the model you're calling. Then run your own evaluations at different levels, compare the results, and set `output_config.effort` from what you find. Example code that pairs a 10000-token budget with `"high"` effort demonstrates the shape of the request, and it isn't a formula for turning one value into the other.